What happens when real-time voice meets frontier intelligence, and which opportunities does that open for every customer conversation? Two speakers take up those questions in a session that can be watched on demand on claude.com. Anthropic is represented by Marius Buleandra of its Applied AI Team, and Vapi by its CTO and Co-Founder, Nikhil Gupta. Their webinar carries the title "Voice and Intelligence: Building the Human Interface for Customer Experience".